**Q: What goes in `{project_id}` for the Claude Compliance API collaborators call? The project's name?**

Use the ID rather than the name. In `GET /v1/compliance/apps/projects/{project_id}/collaborators`, the List project collaborators endpoint of the Claude Compliance API, `project_id` is a string path parameter holding the project ID exactly as the list endpoint returns it. Such an ID looks like `claude_proj_abc123`. With that example value, the request path becomes:

```
GET /v1/compliance/apps/projects/claude_proj_abc123/collaborators
```

In practice, you take the ID from the list endpoint's response and place it in the path unchanged, including the `claude_proj_` part shown in the example.